**Should I write a "go deeper, be thorough" preamble? Claude Sonnet 5 at `medium` gives thin analysis on a tricky architecture problem and never volunteers extras.**

Change the setting before you change the prompt. Claude Sonnet 5 respects the effort parameter strictly, and this shows most at the low end. At `low` and `medium` it scopes its work to what you asked for and does not go beyond the request. That restraint is useful: it helps latency and cost.

When the problem is complex and the reasoning looks shallow, raise effort to `high` or `xhigh` instead of prompting around the symptom. Claude Sonnet 5 defaults to `high`, and `xhigh` is the level recommended for the hardest coding and agentic work.